Five Zoom APIs retrieve ZVA data: engagements, transcripts, surveys, query details and variable details. A developer looking up which classic OAuth scope covers them will find all five grouped under `zva_report:read:admin`, whose short description reads "View zva engagements". The grouping comes from `classic-scopes.md` in the oauth skill of the Zoom plugin for Claude, part of the anthropics/knowledge-work-plugins repository.